**How the remote Microsoft 365 connector connects**

The remote Microsoft 365 connector is the Anthropic-hosted option that gives Claude Desktop on 3P access to an organization's Outlook, OneDrive, SharePoint, and Teams data. Its connection has two parts. The desktop app authenticates with an app registration that the organization creates in its own Microsoft Entra tenant. Anthropic's Microsoft 365 connector service then performs the Microsoft Graph calls, acting on behalf of the user who signed in. Data in transit passes through Anthropic's infrastructure, which is based in the United States.